An authentication system refactor estimated at 3-4 days was finished in 6 hours by an engineering team profiled in an Anthropic case study. The same tool served the team for feature work, legacy refactoring, debugging and test writing, and it was especially valuable for framework migrations and for making sense of unfamiliar code. Engineers began using it on the day they installed it, with no implementation needed. The team was Mintlify's, and the tool was Claude Code.